**Q: In a multi-turn Claude agent, the cache breakpoint should keep moving forward as the conversation grows, correct?**

Correct. A breakpoint marks how far the Claude API writes the context to the prompt cache, so its position determines what gets stored. For multi-turn applications such as agents, Anthropic recommends moving the breakpoint to the latest message in order to keep the cache up to date, and it says to use auto-caching for this. The advice appears as the "update breakpoints" principle in Anthropic's April 2, 2026 article on agent harness design, among several principles for maximizing cache hits.